**Following an SSO connection from setup to deletion in the Claude Compliance API**

Starting single sign-on (SSO) setup, activating a connection, deactivating it and deleting it are each logged as a separate kind of event in the feed at `GET /v1/compliance/activities`. The start of setup is `org_sso_add_initiated`. Activation is recorded as `org_sso_connection_activated`. Deactivation and deletion are kept distinct, under `org_sso_connection_deactivated` and `org_sso_connection_deleted` respectively, so a filter on one of those two types in the Claude Compliance API does not match the other.